**Worked Example: A Morning Back at Work with Claude and Gmail**

Consider a project manager who returns from a week away with a meeting scheduled for the afternoon. She has added the Gmail connector from the Claude marketplace on claude.com. Her morning happens to cover the three use cases that the marketplace listing names for the connector: catching up on missed email chains, finding a message the user remembers sending, and preparing for meetings.

**Catching up.** A long conversation about the project grew while she was away. The listing says that Claude can read entire email threads to give context, so she asks for an account of the chain and where it ended up.

**Finding her own message.** She recalls sending a schedule before she left but cannot locate it. Searching through a user's messages is another capability in the listing, meant to help find important emails quickly, and she describes the email to Claude so that it can look.

**Preparing for the meeting.** With the thread understood and the schedule found, she has some mail to write. The Gmail connector provides five tools named for writing and sending:

- `create_draft` matches her request for a draft response to look over.
- `list_drafts` matches a check on drafts she already has.
- `reply` matches answering within the conversation.
- `forward` matches passing the schedule to a colleague.
- `send_message` matches sending a new note to the attendees.

The reading half of her morning serves the goals that the listing states, understanding long conversations and staying on top of the inbox, and the writing half draws on the same connector.